**Channel only**, a value of Claude Tag's **How should Claude work in channels with guests** setting, lets a Slack guest talk to Claude. The guest mentions `@Claude` or replies in a thread Claude is part of, and Claude answers. Control of the session is withheld: a guest can't approve a tool or permission request, and can't restart, mute, fork, or stop the session. If a guest clicks approve, nothing is granted. The value applies where the **New** Claude Tag version answers.